A freelance consultant already makes her client slides with an AI tool. Now she needs a simple online home at her own web address, and she wonders whether the same company has moved beyond slides.

Gamma, the AI-powered presentation platform, took on websites as its next act, according to Anthropic's customer story. At the time of that story, the team had recently released a feature, powered by Claude, that lets people use AI to create and publish a website on their chosen domain, the web address where a site lives. It covers both of the consultant's steps, creating the site and publishing it. The story also reports that Gamma had recently raised a Series A funding round led by Accel Partners, and it lists that round beside a strong user base and a compelling vision in calling the company well-positioned to succeed.